A two-person company sells a tool that converts old spreadsheets into reports. They have a single Docker host and no Kubernetes cluster, and they want each customer job to run in a fresh container so that files from one job never mix with another's.

Claude Managed Agents (beta) supports this through the spawn script setup for self-hosted sandboxes. A poller process runs on the host and claims work. For every work item that it claims, it calls a script that you write, exactly once. That script's task is to launch a sandbox for the one session concerned, on any platform, for instance with `docker run`.

After building a sandbox image whose entrypoint is `ant beta:worker run` and saving the script as `spawn.sh`, they start the poller with the `ant` CLI:

```bash
ant beta:worker poll --on-work ./spawn.sh
```

The `--on-work` flag names the script to call.